**Q: What if my commerce agent isn't a streaming web service? Say a console tool, a scheduled job, or something on the Agent SDK?**

The `/scaffold-commerce-agent` command in the commerce-builder plugin (`anthropics/commerce-agents`) describes other shapes for the shell, the code that hosts the agent. A buffered shell returns one turn's events, less `ui_partial`, in one response, and a channel posts it. The console prints each `ui` event as a labeled block. A scheduled shell follows `run_morning_digest.py`, found in `merchant-agent/managed-agents/scheduled-digest/`. If you run on the Agent SDK path, you use the role's `make_options`. The Managed Agents path uses the role's `managed-agents/` directory together with `scripts/deploy_managed_agent.sh`.